**Halting all of an agent's activity with one request**

An operator of self-hosted Claude Managed Agents who needs an agent to stop taking work, and wants its sessions in progress interrupted too, can do both in one request. The refusal of new work lasts until the operator reverses it by unpausing. Expect that some work may keep going regardless. This operation, available since December 9, 2026, is called pausing an agent.